**A leaked key in a public repository**

Priya runs the backend team at a logistics startup. On Monday morning she learns that a contractor pushed a config file containing one of the company's Claude API keys to a public repository. She wants that key dead, with no chance that anyone switches it back on later.

The Claude API's Revoke API Key endpoint, part of the beta organization API, does this. It turns an API key off for good:

```
POST /v1/organizations/api_keys/{api_key_id}/revoke
```

Priya puts the leaked key's ID in place of `{api_key_id}`. Because revocation can't be undone, she double-checks the ID before sending, so that she doesn't permanently disable a key that production still depends on. If the call returns a 5xx error, the key might still work, and she sends the request again.